A developer maintains a recipe assistant that shortens older messages once a chat gets long. While testing Claude Haiku 5.5, he plans to catch any trouble from those edits by watching for failed requests, and to treat a successful response as proof that the history was fine.

That test is incomplete. A Claude Haiku 5.5 thinking block, which holds the model's reasoning, remains valid only while the `system` prompt, the `tools`, and all messages before it stay unchanged. This condition is the prefix check. Failing it might result in a 400 error from the Messages API, or it might not.

His code has to identify and handle both cases: the request that returns a 400 error and the one that fails the check without that error. Keeping the chat append-only, with earlier messages left untouched, avoids the edits that invalidate the blocks.